**Worked example: Claude Opus 5.6 answers for a text box that renders no markup**

An inventory tool shows Claude's replies in a field that prints every character literally. The first system prompt was full of headings and bullets, and it ended with "Do not use markdown in your response". The rewrite below uses the Python SDK.

```python
import anthropic

client = anthropic.Anthropic()

system_prompt = (
    "The assistant is Claude, created by Anthropic. "
    "The current model is Claude Opus 5.6. "
    "Your response should be composed of smoothly flowing prose paragraphs. "
    "Format your response in plain text only. Do not use LaTeX, MathJax, or any "
    r"markup notation such as \( \), $, or \frac{}{}. "
    "Write all math expressions using standard text characters "
    '(e.g., "/" for division, "*" for multiplication, and "^" for exponents).'
)

message = client.messages.create(
    model="claude-opus-5-6",
    max_tokens=1024,
    system=system_prompt,
    messages=[
        {"role": "user", "content": "How do I work out average daily stock use?"}
    ],
)

print(message.content)
```

The opening two sentences name the assistant, its maker and the model. That is how an application gets Claude to identify itself correctly when a user asks what they are talking to.

The third sentence replaces the prohibition with a description of the wanted result. Telling Claude what to produce steers format better than telling it what to avoid.

The remaining sentences deal with math. LaTeX, a markup notation for formulas, is the default in Claude's latest models for expressions, equations and technical explanations. The instruction asks for something like units / days in its place.

One more change is visible in the shape of the prompt: the headings and bullets are gone. A prompt's formatting might carry over into the reply, so stripping Markdown from the prompt can lower the amount of Markdown that comes back.